A new pantry volunteer keeps meeting families whose real trouble is rent or a hospital bill, and he asks whether handing over groceries is the whole job. Mid-Ohio Food Collective treats it as part of the job. Its Chief Innovation Officer, Nick Davis, summed up the goal in Anthropic's case study as "Right food, right time, right place, right service." A pantry visit is usually a symptom of something else, such as a lost shift, a medical bill or a rent increase, and food alone does not fix it. The Food Collective therefore works to connect households to housing, health and benefits support, and to reduce how long they need charitable food assistance. That depends on knowing more about each household than the fact that it visited a pantry.